The MCP tunnels quickstart stack on Claude Platform (research preview) can front your own MCP server once the sample `hello-mcp` server works. Follow this order:

1. Add the server to `docker-compose.yaml`, or run it on the same Docker network.
2. Give it a route in `config/mcp-proxy.yaml`, where the sample's route is `echo: http://hello-mcp:9000`.
3. Restart the proxy:

```bash
docker compose restart mcp-proxy
```